A freelancer building a wedding-planning app hears that Claude can run shell commands and edit seating-chart files by itself, yet she is told the capability is not part of the standard API so far. She asks how anyone gets to use something at that stage.

Beta headers are the mechanism on Claude Platform. They open access to experimental features and new model capabilities ahead of their arrival in the standard API. The capability she heard about is the agent toolset in Claude Managed Agents, a group of built-in tools including `bash`, `read`, `write` and `edit`, and its required header is `managed-agents-2026-04-01`. With that value she can use the toolset today on the Claude API, Claude Platform on AWS or Amazon Bedrock. It is in beta on each and on every model, and Amazon Bedrock lacks the web fetch and web search tools.